After a dependency update, Kofi's TypeScript admin script crashes at startup. A helper that inspects his Claude client for Amazon Bedrock now fails the moment it touches one property, before any request is sent.

The cause is version 0.36.0 (2026-10-20) of `@anthropic-ai/bedrock-sdk`, Anthropic's TypeScript Bedrock SDK. That release made the `AnthropicBedrock` client throw an `AnthropicError` when `userProfiles` or `beta.userProfiles` is read. `AnthropicBedrock` doesn't serve user profiles, and merely reading either property triggers the error. Kofi fixes the script by removing those reads for that client.

The same release changed the package's other client, the Bedrock Mantle client named `AnthropicBedrockMantle`. From 0.36.0 it began sending `user_profile_id` in the request body on Messages requests and on token counting requests.